**Glossary for the Anthropic–HCLTech partnership of October 21, 2026**

**AI Force.** HCLTech's platform for running IT services on behalf of clients. The enterprises that HCLTech serves receive IT support, code remediation, and digital employee services through it. Claude and Claude Code were to be integrated into the platform.

**Global Premier Partner.** The top tier of the Claude Partner Network. A partner needs 1,000 certified practitioners to meet its requirement. HCLTech became a partner at this tier when Anthropic announced the partnership.

**HCLTech.** The global technology company that partnered with Anthropic. Its solutions are provided for these sectors:
- financial services
- manufacturing
- life sciences and healthcare
- technology
- semiconductor
- telecom and media
- retail and CPG
- mobility and public services

**HCLSoftware.** An Anthropic ISV partner as of the announcement. It was to embed Claude in select products across cybersecurity, automation, business process applications, and application development.

**ISV.** Short for independent software vendor. In this partnership, the ISV partner status went to HCLSoftware, while the Global Premier Partner status in the Claude Partner Network went to HCLTech.